Rebuilding the complete text of a document fetched from Glean's `/getdocuments` endpoint takes a join, because the plain text arrives in pieces. The pieces follow reading order, but each backend decides where to cut them, whether by section or by chunk. The example used by the enterprise-search skill in anthropics/claude-tag-plugins joins them with newlines:

```bash
jq -r '.documents["12345"] | .content.fullTextList | join("\n")'
```

The array that carries those pieces is named `content.fullTextList`.